**I was about to build a token-refresh job for the authenticated MCP tools my agent calls in Claude Managed Agents. Is that really on me?**

You can skip that job. In Claude Managed Agents (beta), OAuth credentials for MCP tools that require authentication are stored in a vault, and Anthropic manages token refresh on your behalf. Your part is to create the vault, register the credentials in it, and reference it by passing `vault_ids` when you create the session.

The parameter's spelling depends on the SDK: `vault_ids` in Python, `vaultIds` in Java, `vaultIDs` in PHP, `VaultIds` in C#, and `VaultIDs` in Go. The guide Authenticate with vaults explains how to create vaults and register credentials.